**Instructions hidden in a support ticket**

Someone who can influence a ticket's wording can write instructions into it, and a Claude API tool that reads the ticket delivers them to Claude as part of its output. An email, a build log or a fetched page can serve the same purpose. This attempt to redirect Claude through text that a tool carries is called indirect prompt injection, and every kind of tool, async or not, can be its channel.